A failed no-click sign-in doesn't lock anyone out of a managed MCP server in Claude Desktop: the user falls back to the ordinary sign-in with a click. This holds whether the administrator turned on **Auto-connect** or **Auto-connect with your identity provider**, the two switches available from version 20.10192.0. To learn what went wrong, open Claude Desktop's `main.log`, search for `auto-connect: not connected` or `auto-connect: left for Connect`, and read the cause given under `why`.